**One option, three spellings: requesting previews from Claude Managed Agents**

The switch for live previews in Claude Managed Agents (beta), which deliver assistant text incrementally on an event stream, looks different depending on where it is typed.

**In HTTP** it is the query parameter `event_deltas[]`, given once for each event type to preview. The accepted values are `agent.message` and `agent.thinking`.

```
GET /v1/sessions/{id}/events/stream?event_deltas[]=agent.message&event_deltas[]=agent.thinking
```

**In a shell** the bare brackets are a glob pattern. Either put the URL in quotes or percent-encode the brackets:

```
"/v1/sessions/{id}/events/stream?event_deltas[]=agent.message"
event_deltas%5B%5D=agent.message
```

**In the Python SDK** the brackets disappear and the option becomes a list argument named `event_deltas`:

```python
stream = client.beta.sessions.events.stream(
    session_id=session.id,
    event_deltas=["agent.message"],
)
```

Whichever spelling is used, the same rules apply. The opt-in covers only the connection that sent it and is not stored on the session. A value outside the two accepted ones gets a 400 response, and so does a list of more than 100 values.

The path deserves as much attention as the parameter, because two stream endpoints accept it and they preview different things:

- `GET /v1/sessions/{id}/events/stream` is the session-level stream. Its previews are limited to the primary thread.
- `GET /v1/sessions/{sid}/threads/{tid}/stream` is the stream of a single session thread, and it previews that thread. The thread endpoints are beta-gated, so a request without the managed-agents beta header gets a 404.